A service turns recorded family interviews into book-length memoirs. When a long chapter stops short, the developer's workaround pastes the last paragraph into a new request, asks Claude to "carry on from here", and trims the overlap by hand.

Resumable Messages is the Messages API feature made for this job. It continues a long response from the point where it stopped, and it works with a resumption token. Rather than quoting text back and matching seams, the memoir service uses the resumption token to have Claude pick the chapter up where it left off. The feature concerns a single long response, such as one unfinished chapter.